**Keeping internal legal analysis out of a demand letter**

A demand letter goes to the counterparty, so any sentence that would expose the substance of internal legal analysis, and not just its conclusion, has to be reworded first. The user is asked about this before drafting starts, and a yes answer means rephrasing comes ahead of the draft. The check is named the privilege waiver scan, and it is the fifth of seven items in the pre-draft gate of `demand-draft`, a skill in Anthropic's litigation-legal plugin within the claude-for-legal repository.